**Q: If I run `/privacy-legal:matter-workspace` while my config shows workspaces as disabled, it just fails with an error, doesn't it?**

No, the skill instructs Claude not to raise an error. In the privacy-legal plugin from Anthropic's claude-for-legal repository, the matter-workspace skill starts by reading the `## Matter workspaces` section of the practice-level CLAUDE.md. An `Enabled` value of `✗` is the expected state for in-house users. Claude is told to explain that matter workspaces are off and that the plugin works from practice-level context automatically. For users who actually work across multiple clients, it suggests re-running the setup interview and selecting a private-practice setting:

```
/privacy-legal:cold-start-interview --redo
```

Everyone else is told that they don't need `/matter-workspace` at all.